**How can I find out when the OAuth credential my agent uses for an MCP server can't be renewed anymore?**

Subscribe to the `vault_credential.refresh_failed` webhook in Claude Managed Agents (beta). It belongs to the vault events and fires when a credential of type `mcp_oauth` cannot be refreshed. There are two triggers: the refresh token is invalid, or the OAuth server returned an irrecoverable error.

Like other Managed Agents webhooks, it delivers the event `type` and `id` without the full object. Once it arrives, fetch the credential with a `GET` call if your handler needs its details.